**Q: We're a nonprofit on Claude Team. No extra charge for the nonprofit plugin and no manual install, right?**

Right on both counts. The Claude for Nonprofits plugin is installed automatically for nonprofits on Claude Team and Enterprise plans, and it comes at no additional cost. A nonprofit on the Enterprise plan gets the same terms as one on Team. The plugin is a set of skills and connectors covering fundraising, marketing, hiring, and board support. Because installation is automatic, a team can begin with the recommended first step, which is asking Claude to map where the organization keeps its information.